Devendra has an empty `main` function and a C++ project that will become a note-taking bot for Zoom calls on Linux. He wants to know what has to run before anything else.

Initialization is step 1 of the transcription bot pattern in the Meeting SDK Linux guide, part of the partner-built Zoom plugin in Anthropic's knowledge-work-plugins repository. The code fills an `InitParam` structure with three settings and hands it to `InitSDK`:

```cpp
InitParam init_params;
init_params.strWebDomain = "https://zoom.us";
init_params.enableLogByDefault = true;
init_params.rawdataOpts.audioRawDataMemoryMode = ZoomSDKRawDataMemoryModeHeap;
InitSDK(init_params);
```

The settings give the web domain, turn on logging by default, and select the heap memory mode for raw audio data. The guide describes this step as stable across versions, unlike the later join step, where field names need checking against the SDK version. Authentication comes next.